One customer question can call for product history, account context and knowledge of the code. When AI work at Firecrawl sat in sessions that only one person could see, each such question meant an engineer stopping to reconstruct the problem, and requests for better internal support tools put another handoff between the customer and an answer. For these reasons, Anthropic's case study identifies support as the Firecrawl team that bore the most cost before Claude Tag, Anthropic's agent for team channels, came into use.